# Worked example: an overnight job on Claude Agent SDK for TypeScript 0.3.354

A team runs a nightly agent that nobody watches. It uses `persistSession: false` and turns on unattended retry mode with `CLAUDE_CODE_RETRY_WATCHDOG`.

Early in the run, Claude issues a command that opens with a long `sleep` to wait for a build. Before 0.3.349 that command would have been blocked. Here it runs, and on reaching its timeout it moves to the background instead of being stopped.

Later the account hits a usage limit. While retry mode waits for the limit to reset, the job receives an `SDKAPIRetryMessage` with the `usage_limit` field that 0.3.348 added. The field carries `rate_limit_type` and `resets_at`, so the job logs which limit was reached and when it resets.

When a result message arrives, the job reads `credential_expires_at` to decide whether someone needs to sign in before tomorrow's run. The team uses an Enterprise Admin Console sign-in, which this value has covered since 0.3.347: it gives the earlier of two moments, the end of that sign-in and the end of the login.

The last step is to copy each background task's `output_file` into the job's own logs while the session is alive. Order matters, because 0.3.354 changed `persistSession: false` to remove that file on a normal exit of the Claude Code process. A copy step scheduled after shutdown would find nothing to read.